**Planning a new key with `read:org_audit`. Does that pull in token usage and each member's limit too?**

No to both. On an Enterprise Admin API key, `read:org_audit` doesn't cover the analytics APIs or the Spend Limits API. Each has its own scope:

- `read:analytics` reads token usage and cost reports through the Usage and Cost Analytics API, along with engagement, adoption, cost, and usage reports through the Claude Enterprise Analytics API.
- `read:spend_limits` reads the spend limit that applies to each member and members' increase requests.

You don't need separate keys, because one key can hold scopes from several APIs. Select these two when the key is set up. The primary owner has to select them, and is also the only person who can create a key with `read:org_audit`.